**Q: There's an MCP interest group for my topic and they love my idea. Can they sponsor it? And what if no group covered it at all?**

An interest group can help you frame the problem, but in the Model Context Protocol (MCP) project it is a working group that sponsors a Specification Enhancement Proposal (SEP). When an interest group covers the area and no working group does, the interest group can start a working group for the idea through the forming-a-group process, and the new working group becomes the sponsor. That is the normal path for areas an interest group owns. If neither kind of group covers the area, propose a new working group yourself through the same process. A thread in `#general` on Discord can help you find people to join it.